A university computing club organizer wants to run a short contest and is looking for a format in which everyone competes on equal ground while an audience follows along.

One example is the workshop "Agent Battle: Mine the most diamonds in 45 minutes," scheduled for May 7, 2026, at Code w/ Claude 2026 San Francisco, Anthropic's developer conference. It was billed as a "head-to-head agent build-off on a shared game harness," meaning a contest in which participants build competing agents against a common game setup.

The listing described three steps. Participants were to build an agent, submit runs, and then watch scores and a live game feed stream to a leaderboard on the big screen. The shared harness supplies the common ground the organizer wants, and the screen gives the room something to follow. The listing framed the goal as a question: "Can you build the top-performing agent in the room?"